**Q: If I never set effort on a Claude API call to Claude Sonnet 5.5, what do I get? It's for an overnight report summarizer, so nobody is waiting on it.**

You get `high`, the default for Claude Sonnet 5.5 on the Claude API. Effort is the main control for how much the model thinks, which in turn affects quality, latency, and cost. The levels you'll see for this model are `low`, `medium`, `high`, `xhigh`, and `max`.

The default fits your case. `high` is the recommended starting point unless a workload is agentic or latency-sensitive, and an overnight summarizer is neither. Treat it as a first setting and confirm it with a sweep against your own evals. Move to `xhigh` or `max` only where you've measured a quality gain.